**Passing a declined request to another model**

Priya runs the backend of a chemistry tutoring app. When a question gets declined, her code throws the whole exchange away and shows the student an error. She would rather let a second model pick it up.

The beta Claude Messages API (POST `/v1/messages`) supports this through refusal resumption. If the request enables `resumption`, a refusal's `stop_details.resumption` may have `type: "available_on_other_model"` and an opaque `token` that lets another model take over the turn. Without `resumption` enabled, the field is `null`.

To use the token, Priya sends the request again with `model` set to a permitted fallback target of the model that refused, leaves out `fallbacks`, and adds:

```json
"resumption": {"type": "enabled", "token": "..."}
```

The token value replaces the dots. It expires 5 minutes after the refusal, so her retry cannot wait in a slow queue.